**Merging, grouping and ordering search results**

Before Claude assesses confidence or writes an answer from a cross-tool search, it is told to do three things in sequence. Information repeated in different tools gets merged, related results get grouped around a theme or topic, and those groups and their items get sorted by relevance to the user's query. These steps are named Deduplicate, Cluster and Rank, and they form the first half of the workflow in knowledge-synthesis, a skill of Anthropic's enterprise-search plugin (knowledge-work-plugins GitHub repository).